A financial analyst opened a chat by asking Claude to tidy a short table, and it was assigned Haiku 5.5. Twenty messages later, the same conversation has turned into a demanding forecasting exercise, yet the model hasn't changed. He expected it to step up by itself.

His chat was started on Auto, the model picker option for the model router, a beta feature of unified Claude for Enterprise plan organizations. Auto chooses a model when a new chat begins, and the chat then stays on that model to preserve the prompt cache. The model can change if the member switches models. To continue the forecast on something larger, the analyst can select another model he has access to, such as Opus 5.5, in the picker. He can also start a new chat on Auto, where his first message gets a fresh pick.